**Question:** I remember Sonnet 5's $2/$10 pricing being shown as a limited-time promo in Claude Code. Does Claude Code treat it as the normal price now?

**Answer:** Yes. Claude Code 2.1.243 updated how Sonnet 5's price is presented. The $2/$10 per Mtok (per million tokens) pricing is now shown as Sonnet 5's standard list price rather than as a limited-time promo. The update was made in two places: the `/model` picker and the bundled `claude-api` skill. The figures you remember are the same ones; what changed in 2.1.243 is that both places now describe them as the standard list price.